**Q: I've been told Anthropic's Compliance API goes beyond reading data, and that you can also delete things selectively with it. True? And what else do teams build on it?**

That's correct. According to Anthropic's August 20, 2025 announcement, administrators can use the Compliance API to manage data retention through selective deletion capabilities. The API gives Enterprise organizations real-time programmatic access to Claude usage data and customer content, and it is meant to help them better meet regulatory requirements. Compliance teams can build continuous monitoring and automated policy enforcement systems on it. Administrators can also integrate Claude data into existing compliance dashboards and automatically flag potential issues. Anthropic said this provides the visibility and control needed to scale AI adoption while meeting regulatory obligations.